For years of InvokeModel code, a media company's editing assistant has run on Amazon Bedrock (bedrock-runtime). Editors now hold very long revision sessions, and the developer wants old feedback summarized while the newest rewrites stay word for word. Before building it, she checks whether her model qualifies.

Claude's keep-tail compaction summarizes the turns before a cut point she chooses and leaves later turns verbatim after the summary block. On Amazon Bedrock (bedrock-runtime) it is in beta through the InvokeModel API, with `compact-2026-09-04` sent in the request body. These models are supported there:

- Claude Fable 5.2, 5.1 and 5
- Claude Mythos 5.2 and 5.1
- Claude Opus 5.6, 5.5, 5, 4.8, 4.7 and 4.6
- Claude Sonnet 5.6, 5.5, 5 and 4.6
- Claude Haiku 5.5

Claude Mythos 5 and Claude Mythos Preview do not appear on this platform's list.